**How Figma Make Widens Participation in Product Development**

Figma is a collaborative design and development platform where teams create digital products. One of its products, Figma Make, is powered by Claude and creates interactive prototypes or apps from a written description or from an existing Figma design. Anthropic's case study of Figma argues that the effect goes beyond individual productivity: Claude also democratizes who can contribute to product development.

Alex Mullans, a product manager at Figma, gave two examples of people who gain a way in. The first is the product manager whose thinking runs in spreadsheets and data tables. According to Mullans, that person can now create a visual prototype to communicate an idea. The second is the engineer, who can quickly mock up an interface without spending time with CSS, the language used to style web pages. Mullans summed up the pattern in one sentence: "Everyone across the organization can contribute more effectively to the design process."

The case study describes this as a shift that goes deeper than tools, because it is changing how teams approach product development. It names three crossings of the usual job lines: engineers can design, product managers can prototype, and designers can ship software. In its account, Figma Make is blurring the boundaries between these roles, and it helps everyone visualize an idea, participate in the design process, and bring a product to life.